**Picking the right `previous_message_id` after a conflict**

Sometimes a continue request on the Claude Messages API is rejected because it points at the wrong response. The correct `id` depends on timing. If the newer response already exists, use that latest `id`, and resend the whole conversation in a new create request only when you never got it; this case is `thread_already_continued`. If another request is still running, let it finish and use its `id`, or resend everything; this case is `thread_continue_in_flight`. Both are 400s in the message threads beta (`message-threads-2026-08-12`).